**Why time is the riskiest setting in Claude for Manufacturing**

Claude for Manufacturing is a plugin in the anthropics/claude-plugins-official GitHub repository. Its onboarding skill includes a reference file, `time-config.md`, which names two things as the highest-risk correctness issues in the plugin: aligning timestamps across systems and defining shift boundaries. Both are established in only one place, the time interview and offset self-check that the file describes. The answers are written into the source clock table under `## Plant context` and into the site blocks, following `config-profile.md`.

The danger comes from how quietly a time error behaves. The file calls a misaligned timestamp "a hole that looks like a value." No error is raised. The record exists, it is well-formed, and it is wrong by an hour. Each correlation built on it downstream carries the same error and still looks perfectly reasonable.

Two skills show the cost. The first, `root-cause-capa`, places sensor, inspection, production and maintenance data on a single timeline around an event. The file warns that when the clocks are off, this skill finds a spurious correlation, presents it with confidence, and closes the investigation on the wrong cause.

The second, `daily-production-report`, calculates availability against planned production time. An incorrect shift boundary therefore makes every figure for OEE (overall equipment effectiveness) wrong. The file points out that OEE is the number everyone in operations knows by heart, so a wrong value destroys trust in the entire report.